Claude Opus 5 and Claude Haiku 5.5 have the same tool use system prompt counts on the Claude API. This prompt, included automatically when a request uses `tools`, takes 286 tokens when `tool_choice` is `auto` or `none`. It takes 406 tokens when `tool_choice` is `any` or `tool`. Both figures assume that at least one tool is provided.